**How do I send both a JSON payload and URL arguments to an unlisted route?**

*The route isn't part of the documented Claude API, so there's no typed method. I already have a configured Anthropic TypeScript client.*

Call an HTTP verb method on that client. `client.get`, `client.post` and the other verbs take the path first and an options object second, where `body` holds the payload and `query` holds the URL arguments:

```typescript
await client.post("/some/path", {
  body: { some_prop: "foo" },
  query: { some_query_arg: "bar" }
});
```

The library is typed for the documented API, and these methods are its way to reach endpoints outside it. Options set on the client, retries among them, are respected for these requests as well.